**Untrusted tool output and `tool_result` blocks**

`tool_result` blocks are where tool output belongs in a Claude API conversation. It should not be moved into a `system` prompt or a plain user `text` block. All of that output should be treated as untrusted. For async tools, the rule covers a call's first result, its late results (those that arrive later in the conversation), and the output of every other tool while the call is running.